`client.Organization.SpendLimits.Effective.List` lists an organization's effective spend limits in the Anthropic Go SDK. It calls GET `/v1/organizations/spend_limits/effective` with a `context.Context` and a query of type `anthropic.OrganizationSpendLimitEffectiveListParams`. The items in the returned page are of type `anthropic.SpendSummary`, so the full result is a `*pagination.PageCursor[anthropic.SpendSummary]` plus an `error`.

```go
client.Organization.SpendLimits.Effective.List(
	ctx context.Context,
	query anthropic.OrganizationSpendLimitEffectiveListParams,
) (*pagination.PageCursor[anthropic.SpendSummary], error)
```